When the available material can't settle whether a patent claim element is met, the mapping is labeled `needs-evidence`. An absent element is `not-found`, and a partly present one is `partial`. Claim language that reads on the accused feature or prior-art disclosure is `literal`, or `literal-construction-dependent` if it is literal under one construction and fails under another. An outcome that hinges on construing a disputed term is `construction-dependent`. All six labels work in infringement charts and invalidity charts alike in `/claim-chart`, a skill of Anthropic's litigation-legal plugin.